Typing the same multi-step instruction into Claude Code for the second time is a signal worth acting on. The instruction might be the list of things to do before a release, the recipe for a migration, or the checks to run before opening a pull request. Whenever a team keeps repeating a procedure like these, the place to put it in Claude Code is a skill.